**How can I tell my Idira SWA federation to the Claude API is really working? I got a reply, is that enough?**

A reply is half of the check. For the file-based setup, where spiffe-helper writes the JWT-SVID (your workload's short-lived identity token from Idira Secure Workload Access) to a file that the SDK reads, look for two things:

1. Claude answers your request.
2. The **Authentication events** tab on the Workload identity page in the Claude Console lists a successful token exchange.

The second item shows that Workload Identity Federation traded the JWT-SVID for an Anthropic access token. When Claude replies but no exchange is listed, the SDK used another credential. Unset `ANTHROPIC_API_KEY` and `ANTHROPIC_AUTH_TOKEN` and try the request again.